**Will a recurring task in my Claude Code session just run forever if I never close the session?**

No. A recurring session-scoped scheduled task, such as a fixed-interval `/loop`, expires 30 days after you create it. If the session is still running at that point, the task fires one final time and then deletes itself. Tasks created before Claude Code v2.1.330 have a 7-day limit instead.

You have two ways to keep the work going. Before the expiry date, ask Claude to cancel the task and create it again. Or move the job to cloud scheduled tasks or Desktop scheduled tasks, which survive independently of any session.